A contractor joins a robotics company to work on its test-rig agent. She is told that the company "already has the version we run ourselves", but she also belongs to her own Claude Console organization and isn't sure how to get the software.

Access to self-hosted Claude Managed Agents, in which you host the service and the sandboxes on your own infrastructure, is by request, and there are two cases.

If you belong to a Claude Console organization that already has access, sign in to the Claude Console at https://platform.claude.com and switch to that organization. That is the contractor's path, provided she is a member of the robotics company's organization.

Otherwise, contact your Anthropic account team to request access to the download. If it turns out that the company never asked, its account team is the place to start.